**Q: Do I have to type the slash command, or is the corporate-legal diligence-issue-extraction skill also meant for plain requests like "review the data room"?**

Plain requests count. The skill, part of the corporate-legal plugin in Anthropic's claude-for-legal repository, describes itself as meant for use when a user says "review the data room", "extract issues from [folder]", "diligence review" or "what's in the VDR", or simply points at documents in a virtual data room (VDR).

Its purpose statement gives a picture of the job: "The VDR has 2,000 documents. Somewhere in there are the 30 that matter for the deal." The skill reads documents against the house diligence categories and materiality thresholds to find those issues, then writes them up in house memo format.